Freeing people to focus on decisions and judgment is the aim of the division of labor that Anthropic proposes for financial firms. In Anthropic's account, every team's working day mixes routine tasks with decisions that need a human, and before AI the same staff had to carry both loads. The routine share can now go to Claude. Anthropic makes this argument in its guide "The AI investment firm", in the chapter titled "The new operating model".